Long operations in a Windows app built on the Zoom Video SDK belong in async code or on another thread, and callbacks should return quickly. The reason is that a call such as `std::this_thread::sleep_for`, or an infinite loop such as `while (waiting) { }`, placed inside `onSessionJoin()` holds up the message loop and prevents message processing. This advice appears in `windows-message-loop.md` from the Zoom plugin for Claude, as "Mistake 3: Blocking the Message Loop".